**Severity floor in `/policy-redraft`**

The `/policy-redraft` skill, part of the regulatory-legal plugin in Anthropic's claude-for-legal repository, applies a severity floor to its output, the Policy Redraft Memo. If the upstream gap is rated 🔴 or 🟠, the memo's Bottom line carries that same severity. The skill's stated reason is that "Silent demotion is a contradiction a reviewing lawyer cannot see." For the rule itself, it points to `## Cross-skill severity floor` in the plugin's CLAUDE.md.